Adding a memory with Claude's beta Memory Stores API requires naming the memory store it goes under, because the store ID is part of the URL. That operation, Create a Memory, is `POST /v1/memory_stores/{memory_store_id}/memories`. To see a store's memories, a developer sends a GET request to the same nested path, `GET /v1/memory_stores/{memory_store_id}/memories`, which is the List Memories operation.